**Four misconceptions about moderating several messages at once with Claude**

These corrections apply to Anthropic's Python batch moderation example for the Claude API, in which `claude-haiku-4-5-20251001` is asked to check a group of user messages against a list of unsafe categories.

**"Each user message becomes its own conversation turn."** The whole group is written into one prompt string. A single `client.messages.create` call sends it, with `messages` set to `[{"role": "user", "content": assessment_prompt}]`. Ten comments or thirty, there is one request and one user turn.

**"The reply has a verdict for every message."** The prompt asks for a JSON object whose only top-level key is `"violations"`, and that array lists just the messages that contain a violation:

```
{
  "violations": [
    {
      "id": <message id>,
      "categories": [list of violated categories],
      "explanation": <Explanation of why there's a violation>
    }
  ]
}
```

An entry identifies the message with `"id"`, names the violated categories in `"categories"` and gives the reason in `"explanation"`.

**"The prompt asks for a set number of violations."** It sets no quota. One of its notes reads "Select any number of violations that reasonably apply." A companion note, "Remember to analyze every message for a violation", tells Claude to examine the full group even though only some messages end up in the array.

**"The biggest possible batch is the best one."** Packing in more messages can reduce costs, yet it might also bring a slight decrease in quality. Settling on the right size for a particular application might require experimenting with different sizes.